# Design note: preparing an AI to work on your research

**Scope.** This note describes the preparation that the Claude Academy course AI Fluency for Scientists (beta) recommends before a life scientist hands work to Claude.

**First decision: collaboration and data.** Planning comes before any work is handed over. Settle how you will collaborate with the AI, and set rules for which data you feel comfortable sharing with it. Withholding data does not rule out assistance, because one of the course's stated outcomes is getting help with analyzing sensitive data without sharing that data.

**Second decision: context.** Without knowledge of your work, AIs tend toward generic answers. The remedy is to supply your research, methods and goals, and to make this context carry over from one session to the next.

**Third decision: verifiability.** The course teaches you to request answers that can be checked, with the code, the assumptions and the sources shown. It also teaches how to hand off a whole workflow and then test whether the result can be trusted.

**Application: a weekly research report.** The course's exercise for a weekly report begins by doing the work once in a chat with Claude:

- The opening request covers the past week's most interesting news, new papers and preprints related to your line of work, with a link and a date for every item.
- You then react to the findings, for instance with "this one is outside my area" or "I already knew about these."
- A follow-up asks what else you might not think to look up.
- The last request is for one idea about something to do differently in your work.